**Normalization of embeddings**

Normalization scales each embedding vector to a magnitude of 1.0 before it is stored in a RAG (retrieval-augmented generation) pipeline with Claude. The embedding API typically handles it automatically, but it is important to know that it happens. In Claude Academy's two-number example, [0.97, 0.34] becomes [0.944, 0.331], and [0.30, 0.97] becomes [0.295, 0.955]. Plotted on a unit circle, both normalized points lie exactly on the circle's edge.